**Do I need a real verification pass to use a coverage-style review prompt with Claude Sonnet 5?**

*My reviewer is a single call. The recommended prompt mentions a later step that I haven't built:*

```text
Report every issue you find, including ones you are uncertain about or consider low-severity. Do not filter for importance or confidence at this stage - a separate verification step will do that.
```

No, a second step is not required. The recommended Claude Sonnet 5 code-review prompt, which opens with those two sentences, can be used even when no verification stage actually exists. Building one is still worth considering: it often helps to take confidence filtering, the dropping of findings the model is unsure about, out of the step where Claude Sonnet 5 looks for bugs.